# Admin checklist: Claude Duet for Mac on Team and Enterprise plans

Use this list when rolling out Claude Duet for Mac, which is available on Team plans and on Enterprise plans in the private beta.

**Access.** The app follows the organization's Claude Duet setting. The Mobile app restriction setting has no effect on it.

**Apps and folders.** Both follow the Computer use setting for Claude Desktop, which is off by default; computer use in Claude Duet for Mac is in beta. An Owner or Primary Owner turns it on in Organization settings > Capabilities > Claude Desktop > Computer use. If it is already on for Claude Desktop, it is on for Claude Duet too. Members with a custom role also need the Computer use permission, and every member still decides whether to use it. Neither feature is available if the organization blocks unattended use, or has the HIPAA-ready configuration, zero data retention (ZDR) for Claude Code, customer-managed encryption keys (CMEK), a custom data retention period, or FERPA or K-12 settings.

**Use from a phone.** The organization needs Remote Control (a Claude Code setting, off by default) and Computer access on. The member turns on "Use this Mac from your other devices" in Settings > This Mac and allows computer use there. One Mac works at a time, awake with Claude Duet open and unlocked for apps, and the member confirms their identity on it every 18 hours.

**Updates.** The app downloads updates itself and usually installs them on quit; Claude Duet > Check for Updates checks at once. With the app in Applications, a non-administrator account clicks "Install Update," enters an administrator's password, and clicks "Install and Relaunch" if asked. If you manage updates, members are directed to you.